Someone who wants to know how reliably requests have succeeded on Claude Code, as opposed to claude.ai or a particular class of Claude API model, can find individual figures for each. Every API model class gets its own uptime number, and claude.ai and Claude Code each get one too. This separate reporting is part of the request-based uptime measurement that Anthropic introduced to the Claude status page in its December 11, 2026 announcement.